An IT category buyer keeps a home-made spreadsheet for every renewal: old clause in one column, new clause in the next, and a tab where she pastes usage numbers and rival quotes. Rebuilding it for each vendor takes most of a day.

In Claude Cowork, the /vendor-review skill already has that shape. It ships with the Operations plugin and evaluates a vendor through cost analysis, risk assessment and a recommendation. It is structured to diff two contract versions into a redline table, which lists each change between the old and new terms, and to turn usage data and comparables (quotes from competing vendors) into negotiating leverage. She adds the Operations plugin, puts the signed agreement, the renewal proposal, her usage export and the comparable quotes in one folder, and runs /vendor-review in Cowork against that folder.